"AI is most effective for advisors when it works with the data and systems they already use," says a partner quoted by Anthropic on the page for Claude for Financial Advisors. The partner claims that advisors can cut preparation time and stay in control while client and portfolio information flows into their workflows. The means it names is a connection between Claude and SS&C Black Diamond Wealth Solutions.